An analyst at a consulting firm has been handed a spreadsheet that contains nothing but eighty website addresses. Her manager wants to know, for each company, what industry it is in, how many people it employs, how much revenue it brings in, and what funding it has raised. Looking each one up by hand is not appealing.

The Apollo.io connector for Claude starts from exactly that kind of input. According to its Claude marketplace listing, it enriches companies using their website domains to find industry, headcount, revenue, and funding details. Enriching means filling in a record with additional data. The listing says this can be done one at a time or in batches, so she can check a single domain when her manager asks about one company, or submit the spreadsheet's domains in batches.